**Q: My MCP server's tools have to be called in a certain order. Can I tell the model that once for the whole server, and can I rely on it to obey?**

You can tell it, but you can't rely on it. A Model Context Protocol (MCP) server may include an `instructions` field in the result it returns for `server/discover`. That field explains to the model how to use the server as a whole, and the order of tool calls is a typical thing to put there. The AI application connected to your server can add the text to the model's context.

There is no guarantee, though. The model might never see the instructions, or might see them and not follow them. Any permission or limit that matters has to be enforced in your server's code.